**`claudeAiImport.enabled`**

`claudeAiImport.enabled` covered more content in third-party deployments after Claude Desktop v4.23118.0 (2026-11-05). Import also brought in projects, memory, scheduled tasks, saved skills, uploaded plugins and some preferences from a Claude Desktop export that the user confirmed was their own. Memory and preferences took effect at once. Tasks, plugins and skills arrived turned off.